A Python tool-use loop for the Messages API can survive a failing tool by catching the exception and turning it into an error result for Claude. The code below fills `result`, a `tool_result` block, for `call`, one of Claude's `tool_use` blocks:

```python
try:
    result["content"] = HANDLERS[call.name](**call.input)
except Exception as exc:
    result["content"] = f"{call.name} failed: {exc}"
    result["is_error"] = True
```

The tool's input is unpacked as keyword arguments. The function to run is looked up by `call.name` in `HANDLERS`, the application's dict that maps each tool name to its Python function.